The per-model minimum cacheable prefix decides whether a short prompt is long enough for Claude API prompt caching. Because each model sets its own minimum, a model change can go either way: a prompt that used to cache may stop, and one that never cached may begin to. Any change of model therefore calls for a re-check of how short prefixes are caching.